**`zoomSdk.config` in the Zoom plugin's Contact Center web example**

`zoomSdk.config` is the first call in "Engagement-Aware State", the Contact Center web example in the partner-built Zoom plugin for Claude (anthropics/knowledge-work-plugins). The call is awaited, sets `version` to `"0.16.0"`, and passes a `capabilities` array with five entries. Three of them begin with `get` and two begin with `on`:

```javascript
await zoomSdk.config({
  version: "0.16.0",
  capabilities: [
    "getRunningContext",
    "getEngagementContext",
    "getEngagementStatus",
    "onEngagementContextChange",
    "onEngagementStatusChange",
  ],
});
```